**How the MongoDB fraud-review cookbook stays provider-agnostic**

Anthropic's fraud-review cookbook for MongoDB Atlas and Claude Managed Agents is meant to be provider-agnostic for embeddings and reranking. It gets there with an adapter that fits the MongoDB Atlas AI endpoint to the `voyageai` interface, and one client covers both the embedding and the rerank work. Because the notebook imports this client instead of defining it inline, it lives in the claude-cookbooks setup package `managed_agents/mongodb_on_cma`, in the module `embeddings.py`.